**Decision Guide: How Should a Claude Skill Be Tested?**

Anthropic's skills guide ties the choice of testing method to two things: the quality the skill must reach and how visible it is. An internal skill for a small team and a skill rolled out to thousands of enterprise users do not call for the same testing. The questions below match needs to the options that the guide describes.

**Do you want quick feedback with nothing to set up?** Test manually in Claude.ai. You run queries yourself and observe what happens, which keeps iteration fast.

**Do you need the same checks to run again after each change?** Use scripted testing in Claude Code, where automated test cases give repeatable validation across changes.

**Do you need systematic runs over a defined test set?** Build an evaluation suite with programmatic testing through the skills API.

**Do you want a review of the skill's design, or ideas for tests?** Turn to skill-creator, a skill that helps build and refine other skills. When reviewing, it flags common issues such as vague descriptions, missing triggers and structural problems. It also identifies risks that the skill will trigger too often or too rarely, and it suggests test cases based on the purpose the skill states.

**Do you expect skill-creator to run those tests and score them?** It won't. The guide notes that skill-creator helps with design and refinement but does not execute automated test suites and does not produce quantitative evaluation results. Automated test cases belong to scripted testing in Claude Code, and evaluation suites belong to the skills API.